UTC is the time zone and HH:MM:SS is the format for times in the incident write-ups of the fictional e-commerce team in Anthropic's "Ship Your First Managed Agent" workshop. A time written with only hours and minutes, or given in a local zone, would not match the team's convention. The requirement is one of five rules in the workshop's postmortem conventions file, `memory-seed/postmortem-conventions.md`, published on GitHub in anthropics/cwc-workshops.